**Runtime check for "is this a message object" in both PHP and Ruby?**

*We have a validator in each language. I assumed an instance check against `MessageParam` was still fine.*

That check now comes back false in both. In the SDKs for Claude API version `2026-10-21`, messages are instances of one class per role. In PHP, no object is a `MessageParam` any more, so `instanceof MessageParam` is false; name `UserMessageParam`, `AssistantMessageParam`, and `SystemMessageParam` instead. In Ruby SDK v2, `message.is_a?(Anthropic::MessageParam)` is `false`, but two other forms keep matching: a `when Anthropic::MessageParam` branch, and `grep`.

```ruby
typed = messages.grep(Anthropic::MessageParam)
```